"What happens first, the pictures or the words?" A bike shop owner asks this while deciding how to spend a free afternoon on summer promotion, since he wants to know the order of the work ahead.

The worked example for the canva-creator skill, part of Anthropic's small-business plugin, runs in four stages for a sample boutique. Stage 1 is a posting calendar, which Claude presents for approval. Stage 2 is Canva asset generation, where the designs for the posts are created and exported as previews. Stage 3 is caption drafts, and Stage 4 is HubSpot staging, where the posts are queued on a schedule. So in that example the images come before the captions. The boutique owner approves the calendar, the previews and the captions in turn before the posts are staged in HubSpot.